The vaults feature of Claude Managed Agents, which registers per-user credentials for use in sessions, is in beta under the header `managed-agents-2026-04-01`. It is offered in beta on three platforms: the Claude API, Claude Platform on AWS, and Claude Models on Google Cloud (Anthropic managed). Zero data retention (ZDR) does not apply to it, with one exception for self-hosted Managed Agents under Legacy ZDR. Sessions are stateful resources whose transcripts remain until you delete them.